Before throwing away a saved ID that produced a `404` in the beta Claude Tag API for Claude Enterprise organizations, check whether the workspace list loads. A failure there leaves open that the ID is still good, so hold on to it until the listing error is fixed. Otherwise the channel or workspace is gone or has been given a different ID. The up-to-date workspace ID appears in the workspace list, and a channel can be located through Slack's own IDs.